Shoptet Sales & CRO Skills - Automations.app is a plugin listed in the Claude marketplace, and it bundles ten skills for Shoptet. Its listing names the areas the skills address: storefront audits, product variants, checkout and shipping, coupon profitability, opt-in capture, lifecycle email, Multishop, shopping feeds, and conversion testing. The scope runs from reviewing the storefront itself through checkout, discounts and email to testing what converts.